**Does `null` mean "everything" in a Claude Tag match field?**

*Can I null out ports, methods and paths to get a wide-open allow rule?*

For methods and paths, yes. For ports, only on a block entry. In the Claude Tag API (beta, Claude Enterprise organizations only), sending `null` for `methods` makes a domain entry match every method, and `null` for `path_patterns` makes it match every path. Setting `ports` to `null` makes a block entry match every port, but an allow entry's `ports` must be a list.

```json
{
  "match": {
    "hosts": ["example.com"],
    "ports": [443],
    "methods": null,
    "path_patterns": null
  },
  "action": {"type": "allow"}
}
```

This allow entry matches any method and any path on `example.com`, on port 443.